**Q: I'm building my own approval dialog around `canUseTool` in the TypeScript Claude Agent SDK. I see `defaultToNo` and `suppressAlwaysAllowRule` in the options. What am I meant to do with them?**

They are hints about how to present the permission prompt. Version 0.3.268 of the TypeScript Claude Agent SDK added both to the options passed to `canUseTool`, the permission callback.

- `defaultToNo` means the prompt should open on its decline option.
- `suppressAlwaysAllowRule` means the prompt should offer no persistent "always allow" choice.

In a custom dialog, that translates to preselecting the decline button for the first hint and leaving out the "always allow" control for the second. Both hints are optional, so your dialog must also work when neither is present.